Where can a tool's definition travel inside a message of a Claude conversation? Four platforms document it, and two AWS and Google names need careful reading. Claude Platform on AWS is included while Claude in Amazon Bedrock is not listed, and Claude Models on Google Cloud (Anthropic managed) is included while Google Cloud Vertex AI is not listed. The Claude API and Microsoft Foundry complete the set. The feature is in beta and is identified as `inline-tools-2026-09-15`.